**Q: I added an environment variable to the `launch` target in the Long-Horizon Coding Agent Demo's Makefile. It worked, and then it vanished after an update. What ate it?**

The `update-runtime-env` target did. In Anthropic's archived riv2025-long-horizon-coding-agent-demo repository, that Makefile target calls `update-agent-runtime` with the full environment variable list, replacing all variables on the AgentCore runtime. A variable that exists in `launch` but is missing from `update-runtime-env` therefore silently disappears on the next update.

The onboarding guide identifies this as the root cause of issues #5 through #13, where `CLAUDE_CODE_USE_BEDROCK=1`, the setting that selects the Bedrock endpoint, was wiped repeatedly. Its rule is "Always keep both targets in sync." Add your variable to `update-runtime-env` as well as `launch`.